A developer of a trading-desk alert tool asked the server for a sign of life every second, then built alarms on that number. The alarms fire constantly because the server checks in less often.

In the MCP Events extension (SEP-3415, created 2026-10-05), the client's number is only a suggestion. A client MAY put `heartbeatMs`, in milliseconds, in the `events/stream` params. The server honors it within its own bounds, such as its CPU budget for idle streams, and clamps it otherwise. The granted value appears in `heartbeatMs` on every `notifications/events/active`, and that grant is authoritative.

With no suggestion, the server picks the interval, and 30 seconds is the recommended default. A heartbeat goes out whenever `heartbeatMs` elapses with no other message on the stream, so busy periods may show none. The developer should read the granted value and base the alarms on it.